**What does the list-sessions response look like at the top level?**

The List Sessions response (`GET /v1/sessions`, Claude API Managed Agents beta) has three top-level fields. `data` is the list of sessions, an array of `BetaManagedAgentsSession` objects. `next_page` is an opaque cursor, meaning a string you pass back unchanged, that points to the following page; it is null when no more results remain. `prev_page` is the opaque cursor for the preceding page and is null when you are on the first page. The two cursors look like this:

```json
{
  "next_page": "page_MjAyNS0wNS0xNFQwMDowMDowMFo=",
  "prev_page": "page_MjAyNS0wNS0xM1QwMDowMDowMFo="
}
```

All three fields are marked optional.